**The Request higher limits button isn't showing on my Rate limits page, although the limits themselves load fine. Why?**

Those two things are authorized differently in the Claude Console for Claude Platform on AWS. Viewing limits bypasses IAM action checks, while **Request higher limits** does not. Check these points:

- `ListAccountRateLimitIncreaseRequests` authorizes seeing the button.
- The button also needs the Admin role in the Claude Console.
- `CreateAccountRateLimitIncreaseRequest` authorizes sending the request.
- Both actions are account-scoped. A statement whose `Resource` is a workspace ARN does not grant them, so use `Resource: "*"`.

In a policy, both names take the `aws-external-anthropic` prefix. Neither action has a public API route, so you won't find them among the route-to-action mappings.